**Bare mode, `--safe-mode` and `--setting-sources` versus claude.ai plugins**

These three ways of running Claude Code in the terminal each keep synced plugins, the ones turned on for your claude.ai account, from syncing or loading. Bare mode excludes them, and so does starting with `--safe-mode`. `--setting-sources`, which chooses the settings sources a session loads, excludes them when its list omits `user`. A list that contains `user` avoids that last cause:

```bash
claude --setting-sources user,project
```